**A null-speed fallback entry still ran fast**

A server-side fallback attempt on the Claude API can run at fast speed even though its entry has a null `speed`. That happens under the `server-side-fallback-2026-06-01` beta, which treats the null as if the field had been omitted. The beta that reads `speed: null` as a request for standard speed is `server-side-fallback-2026-07-01`, so check which of the two your request sends before relying on null.